**Q: Pagination on `cost_report`: page numbers or offsets?**

Neither; it uses a cursor. `GET /v1/organizations/analytics/cost_report`, the legacy Claude API cost report for Claude Enterprise organizations (API key with `read:analytics` scope), returns at most `limit` time buckets per page. To fetch more, read the `next_page` field from the response you just received and send its value as the `page` query parameter:

```http
GET /v1/organizations/analytics/cost_report?starting_at=2026-03-01T00:00:00Z&bucket_width=1h&page=<next_page value>
```

Although the parameter is called `page`, it doesn't take a number like 2. The cursor is an opaque string, so pass it back exactly as the previous response gave it.